An online plant shop shows Claude's care advice in a small widget. The developer grabbed the first item in the reply and read its text, assuming that the first item is always the answer.

A Claude API response holds its output in `response.content`, a list of blocks that each have a `type`, such as `thinking` or `text`. Selecting by type removes the assumption about position. In the Anthropic Python SDK, one expression does it:

```python
import anthropic

client = anthropic.Anthropic()
response = client.messages.create(
    model="claude-opus-5-6",
    max_tokens=16000,
    messages=[{"role": "user", "content": "How often should I water a fern?"}],
)
assistant_message = next(
    (b.text for b in response.content if b.type == "text"), ""
)
```

`next()` returns the text of the first block whose type is `"text"`. If no such block exists, the second argument makes the result an empty string.